Tiny captions on worksheets frustrate a reading specialist, who has watched students miss the small word beside a blank that tells them what to write there. He wants to know what size of text to expect on printed lesson materials from Claude.

Two type rules answer him, both from claude-artifact.md, the Design canvas guide in Anthropic's k12-lesson-plan-creation skill (repository anthropics/k12-teacher-skills). The canvas holds printable US-Letter pages that a teacher exports as a PDF. First, body text on those pages is at least 12 point. Second, a label on a writing space is the same size as the question it answers. So if a question is set at a given size, the label on the space where the student writes is set at that size too, not shrunk into a smaller caption. Both rules sit among the guide's requirements for keeping pages printable.